The Claude for Government portal opens in a web browser. Its location is the agency's own Claude for Government address followed by this path:

```
/gateway
```

The portal offers three views (Tenant, Organization admin, and Account), and a person's role determines which of them they can reach once the portal is open.